**What am I agreeing to when I connect an app to Claude? Specifically: training, and what the app gets to see.**

Connecting an app such as Spotify or Instacart gives Claude access to that app on your behalf. On training, your data from the connected app isn't used to train Claude's models. On visibility, the connected app can't see your other conversations with Claude.

The connection is also reversible, since you can disconnect the app at any time. To do that, go to Customize > Connectors, find the app, and disconnect it, and Claude stops accessing it immediately.